contact@voyageai.com is the email address that the Claude Cookbooks embeddings guide gives for two kinds of request to Voyage AI: trial access, and fine-tuning on one's own data. The guide states that Voyage AI, Anthropic's preferred provider for text embeddings, can fine-tune embeddings for a company, and it sends readers interested in that to this address.